Kwame, a construction project manager, wants an inbox recap each morning. He looks through the automation file in Anthropic's email-agent demo and cannot find where to put the time.

The time does not go in that file. For time-based actions such as daily summaries or weekly reports, the demo's listener-creator skill uses a scheduled listener: its config sets `event: "scheduled_time"`, and its handler receives a timestamp rather than an email.

```typescript
export const config: ListenerConfig = {
  id: "daily_summary",
  name: "Daily Email Summary",
  enabled: true,
  event: "scheduled_time"
  // Note: Cron schedule configured separately in scheduler
};

export async function handler(
  data: { timestamp: Date },
  context: ListenerContext
): Promise<void> {
  // Your scheduled logic here
  await context.notify("Good morning! Your daily summary...");
}
```

The cron schedule must be configured separately in the scheduler, outside the listener file, so Kwame sets his morning time there.